Diego, a graduate student in urban planning, is writing about recent changes to bus routes. He only wants material from two city transit websites, and only pages published in the last few months, because broad searches keep bringing him old articles from unrelated places.

With the AWS Web Search plugin from the Claude marketplace, Claude can narrow a search in two ways: to specific domains, or to a publication-date window, meaning a range of dates in which pages were published. Limiting by domain addresses Diego's wish to stay on the transit sites, and the date window addresses his wish for recent pages. Each result includes its URL and publication date, so he can see where and when it was published. This narrowing is done by Claude for a particular search, unlike the administrator-set domain blocklist, which applies to every search.